tfcompat, the breaking-change check of the Anthropic Terraform provider, works by comparing two builds. It builds the provider once from the base, the branch a change targets, and once from the head, the code that contains the change. It then runs Terraform's validate and plan on the same configurations under both builds. The tool lives in `tools/tfcompat/` in the anthropics/terraform-provider-anthropic repository.